# Reconciling two estimates for a log-triage bill on Claude Sonnet 5.6

Ana and Dev each priced the same job: 40 questions asked of Claude Sonnet 5.6 against one log bundle of 1.25M Unicode characters, about 277k words, held in the prompt cache. Their totals for the bundle disagreed.

**Token count.** Dev scaled from "200k tokens is roughly 150k words" and got about 370k tokens. That ratio lines up with models before Claude Opus 4.7, which fit about 750k words in 1M tokens. On the tokenizer introduced with Opus 4.7, 1M tokens is about 555k words or 2.5M characters, so Ana's 500k tokens is the figure to use.

**Cache read rate.** Dev applied 10% of the input price. Reads on Claude Sonnet 5.6 cost 5%, which is $0.10 per million tokens against a $2 base. The 5% rate also covers Claude Sonnet 5.5, Opus 5.6, and Opus 5.5. A 2.5% rate covers Claude Fable 5.2, Fable 5.1, Mythos 5.2, and Mythos 5.1, and 10% applies to the other models.

**Agreed arithmetic**, assuming one write followed by 39 cache hits:

| Approach | Calculation | Bundle cost |
| :-- | :-- | :-- |
| No caching | 40 × 0.5 × $2 | $40.00 |
| 1-hour cache | 0.5 × $4 + 39 × 0.5 × $0.10 | $3.95 |
| 5-minute cache | 0.5 × $2.50 + 39 × 0.5 × $0.10 | $3.20 |

**Answers.** Forty replies of 2,000 tokens make 80k output tokens, or $0.80 at $10 per million.

**A batch alternative.** The Batch API halves input and output prices, so the uncached version would cost $20.00 for the bundle and $0.40 for the replies.